**Troubleshooting: extending an inherited spreadsheet with Claude**

**You need an extended file with working formulas and are not getting one.**
Check Claude's settings first. File creation has to be enabled before Claude can produce an extended version of the spreadsheet in which the formulas work.

**You want Claude to follow cell references across tabs.**
Give it the spreadsheet itself. Uploading the file, for example an XLSX workbook, is what allows Claude to read the formulas and trace references directly. There are two ways to attach it: the (+) button in the chat bar opens a file browser, or you can drag and drop onto the chat box area. Extra data files for the analysis can be added by either route.

**You are concerned about formula errors in a model with many cross-sheet links.**
Review your model selection. Sonnet copes well with simple spreadsheets, but the recommendation for complex inherited financial models is Opus 5.5. When one changed assumption cascades through several tabs, the deeper reasoning of Opus 5.5 leads to fewer formula errors, stronger pattern recognition and a more polished output file. Expect the trade-off of extra time per response.

**You cannot say exactly what differs from the version you inherited.**
Ask Claude for a changelog once it has extended or modified the model:

> Can you create a summary of every change made to this file? List what was added, what formulas were extended, and what assumptions I should call out as new.

A record like this makes the next handoff cleaner and protects you if someone later questions the numbers.